# Code Review: An MCP Setup for Claude Managed Agents

A pull request wires an MCP (Model Context Protocol) server into Claude Managed Agents (beta, header `anthropic-beta: managed-agents-2026-04-01`) over raw HTTP. The body for `POST /v1/agents` reads:

```json
{
  "name": "MCP Agent",
  "model": "claude-opus-5-6",
  "mcp_servers": [
    { "type": "url", "name": "my-tools", "url": "https://my-mcp-server.example.com/sse" }
  ],
  "tools": [
    { "type": "mcp_toolset", "mcp_server_name": "team-tools" }
  ]
}
```

The body for `POST /v1/sessions` reads:

```json
{
  "agent": "agent_abc123",
  "environment_id": "env_abc123",
  "async_tools": { "type": "enabled" }
}
```

**The declaration is right.** Its entry gives `type`, `name` and `url` in the top-level `mcp_servers` array. The author's note proposes adding the server's token there later. Please don't, since authentication goes in a vault, the store for credentials, and stays out of this entry.

**The names disagree.** `mcp_server_name` says `team-tools`, but the declared server is `my-tools`. Change the entry to `{ "type": "mcp_toolset", "mcp_server_name": "my-tools" }`. If the agent also needs `agent_toolset_20260401`, both entries can sit in the same `tools` array.

**Half of the integration is missing.** The agent declares the server at creation, and the session then attaches a vault holding credentials for that server URL. This session attaches none. The corrected body is:

```json
{
  "agent": "agent_abc123",
  "environment_id": "env_abc123",
  "async_tools": { "type": "enabled" },
  "vault_ids": ["vlt_abc123"]
}
```

`vault_ids` is an array, so even a single vault ID is written inside brackets.